Daniel runs operations for a small web shop and has his deployment steps saved as a Claude Code skill. He wants a deployment to start only when he types the command himself, never because Claude judged the code ready to ship.

He should set `disable-model-invocation: true` in the frontmatter of the skill's `SKILL.md`. The default is `false`, which lets Claude load the skill automatically. With `true`, Claude no longer does so, and Daniel triggers the workflow manually with `/deploy`.

```yaml
---
name: deploy
description: Deploy the application to production
disable-model-invocation: true
---
```

The setting has two further effects. The skill can't be preloaded into subagents, and it doesn't run when a session-scoped scheduled task fires with the skill as its prompt. If Daniel later schedules such a task for deployments, it won't run this skill.